A pretrained model, meaning a language model that has had only its initial training on a large unlabeled text corpus, has no inherent skill at answering questions or following instructions. Eliciting the wanted behavior from it often takes deep skill in prompt engineering. Two techniques refine such a model: fine-tuning, which trains it further on additional data, and RLHF (reinforcement learning from human feedback). They make the model more useful across a wide range of tasks.